**A new release of the Claude Enterprise MCP tunnel is out. I assume I just swap the version and run the same steps I use for config edits?**

Not as your first move. A new release starts with the upgrade procedure, called "Upgrade to a new release". That procedure verifies the release and prepares it, and only then hands you over to the general steps for applying a change, meaning the steps that roll an edit out to a running tunnel stack with Helm, Argo CD, `kubectl apply` or Docker Compose.

So you do end up running the familiar deployment steps, but second. On Argo CD, for instance, you set the new chart only after the upgrade's checks pass.